**Do I have to sort the output of `list_sessions()` myself to show the latest ten sessions for a project? I'm using the Python Agent SDK and assumed the oldest come first.**

You don't need to sort. `list_sessions()` orders its results by `last_modified` descending, so the newest session sits at the front of the list. Setting `limit=10` with a project path gives you that project's 10 most recent sessions:

```python
from claude_agent_sdk import list_sessions

for session in list_sessions(directory="/path/to/project", limit=10):
    print(f"{session.summary} ({session.session_id})")
```

This prints each session's display title (`summary`) followed by its unique identifier (`session_id`). Leave out the `directory` argument and the function searches across all projects instead of one.